Pulling data from Box, Egnyte, Chronograph, PitchBook, LSEG, Aiera, MT Newswires, Moody's, FactSet, S&P Global, Morningstar or Daloopa into Claude is possible through MCP (Model Context Protocol) servers, though each provider may require a subscription or an API key. These providers make up the list of MCP data connectors in the README of Anthropic's Claude for Financial Services repository, anthropics/financial-services.